**Q: In the Zoom plugin's Express OAuth sample, the callback trades the code for a token first and checks `state` afterward, right?**

No, the order is the reverse. In the Express.js example from the authentication guide of the Zoom plugin for Claude, the `/auth/zoom/callback` route checks `state` before it does anything with the authorization code. `state` is the random CSRF-protection string that the app saved in `req.session.oauthState` when it redirected the user to Zoom. If the value that comes back in the query string differs from the saved one, the route answers with HTTP 400 "Invalid state" and returns, so the code exchange never runs.

```javascript
const { code, state } = req.query;

// Verify state
if (state !== req.session.oauthState) {
  return res.status(400).send('Invalid state');
}
```